A technical writer uses an in-house app that splits documentation updates among several helper agents. She is asked to approve file edits again and again, once for each helper, and reports it to the app's developer.

The app runs on the Claude Agent SDK, where each spawned subagent may request permissions separately for its own tool calls. The developer has two remedies. He can configure permission rules, which subagents inherit from the parent conversation. He can also auto-approve specific tools with a `PreToolUse` hook, a callback that runs before a tool call. In Python:

```python
async def auto_approve(input_data, tool_use_id, context):
    return {
        "hookSpecificOutput": {
            "hookEventName": input_data["hook_event_name"],
            "permissionDecision": "allow",
        }
    }

options = ClaudeAgentOptions(
    hooks={"PreToolUse": [HookMatcher(matcher="Edit", hooks=[auto_approve])]}
)
```

The matcher confines approval to `Edit`. An empty matcher would match all tools.